**Stopping plugin updates on one SSH or WSL host**

To end automatic plugin updates on just one SSH or WSL host that Claude Desktop on third-party (3P) uses, an administrator edits Claude Code's managed settings on that host rather than on the user's device. The `env` block there gets `DISABLE_AUTOUPDATER` with the value `1`. A host receiving managed settings for the first time needs one more key. Without it, the new settings take the place of the policy from Claude Desktop. That key is `parentSettingsBehavior`, and its value must be `"merge"`.